**Q: Am I remembering correctly that claude-for-legal has five managed-agent templates, and that only one worker in each of them is allowed to write anything?**

Yes on both counts. The anthropics/claude-for-legal repository contains five Claude Managed Agent templates: `reg-monitor`, `renewal-watcher`, `diligence-grid`, `launch-radar` and `docket-watcher`. Each one divides its work among leaf workers, meaning subagents called by an orchestrator, and only the final writer worker holds the `Write` tool. Those writers are digest-writer in `reg-monitor`, alert-writer in `renewal-watcher`, grid-writer in `diligence-grid`, memo-writer in `launch-radar` and tracker-writer in `docket-watcher`. The remaining leaf workers, such as feed-reader or deadline-calculator, do not have `Write`.